Checking whether an order meets a shipping rule, then reporting the verdict as JSON, involves several steps of working out. Claude Sonnet 5.5 frequently goes straight to the answer on such requests with no thinking beforehand, and the habit is strongest at the two lower effort levels, `medium` and `low`. Ranking a list or totaling a document's figures shows the same pattern. These requests are reasoning tasks with JSON output, and the remedy depends on how the format was requested: through structured outputs, which constrain the response text to a schema, or by asking for JSON in the prompt.